# Reference card: four Anthropic SDKs, from install command to reply

Every basic Messages API request on this card has the same parts: a client, the model Claude Opus 5.6, a token setting of 1024, and one user message. Zero-data-retention organizations should check the data retention requirements before choosing that model.

**Python.** Install with `pip install anthropic`. The model is given as its ID string, and `message.content` holds the reply.

```python
import anthropic

client = anthropic.Anthropic()
message = client.messages.create(
    model="claude-opus-5-6",
    max_tokens=1024,
    messages=[{"role": "user", "content": "Hello, Claude"}],
)
```

**PHP.** Composer pulls in the SDK and Guzzle together through `composer require "anthropic-ai/sdk" "guzzlehttp/guzzle:^7"`. Load `vendor/autoload.php` first, and find the reply in `$message->content`.

```php
use Anthropic\Client;
use Anthropic\Messages\Model;

$client = new Client();
$message = $client->messages->create(
    model: Model::CLAUDE_OPUS_5_6,
    maxTokens: 1024,
    messages: [['role' => 'user', 'content' => 'Hello, Claude']],
);
```

**C#.** The package comes from NuGet by way of `dotnet add package Anthropic`, and the client type is `AnthropicClient`.

```csharp
using Anthropic;
using Anthropic.Models.Messages;

var client = new AnthropicClient();
var message = await client.Messages.Create(new()
{
    Model = Model.ClaudeOpus5_6,
    MaxTokens = 1024,
    Messages = [new UserMessageParam { Content = "Hello, Claude" }]
});
```

**Go.** Fetch the module with `go get github.com/anthropics/anthropic-sdk-go/v2`, keeping the `/v2` suffix in the import path as well. Check `err`, then read `message.Content`.

```go
client := anthropic.NewClient()
params := anthropic.MessageNewParams{
	Model:     anthropic.ModelClaudeOpus5_6,
	MaxTokens: 1024,
	Messages:  []anthropic.MessageParam{anthropic.NewUserMessage(anthropic.NewTextBlock("Hello, Claude"))},
}
message, err := client.Messages.New(context.TODO(), params)
```

The sending method is `create` in Python and PHP, `Create` in C#, and `New` in Go. The token field appears as `max_tokens` in Python, `maxTokens` in PHP, and `MaxTokens` in both C# and Go.